**Questions and answers on log quality in the privilege-log-review skill**

*What does the skill check before judging individual entries?*
The privilege-log-review skill, in Anthropic's claude-for-legal litigation-legal plugin, runs a format check as Step 1. Six fields must be present: date, author, recipients (every TO, CC and BCC), document type, privilege claimed (attorney-client, work product or both), and description. Gaps are flagged for completion ahead of substantive review.

*How detailed must a description be?*
It must say enough for privilege to be assessed while revealing no privileged content. Step 3, which looks for patterns across the whole log, flags descriptions so vague that a court would order in camera review, meaning private inspection by the judge.

*What other patterns does Step 3 report?*
It reports repeating issues that a single decision can settle, for example one third party appearing on 50 entries, and it reports over-designation. The attorney alone decides whether to narrow the log. The skill's reasoning is that under-designation waives privilege while over-designation is correctable.

*Is over-designation then harmless?*
No. The warning shown to a user whose role is Non-lawyer, before service or designation, says that it risks sanctions and loss of credibility. The same warning notes that under-designation risks waiver and that a misdesignated production may be unrecallable. A non-lawyer without attorney review gets a one-page brief for an attorney and a pointer to the professional regulator's referral service.

*Where do these findings appear?*
They go under pattern observations in the output. The template also gives the applicable rule with pinpoint cites marked `[UNCERTAIN — verify currency]`, counts by state, a table of flagged entries, a table of recommended removals that are recorded but not executed, and a count of privileged entries. The attorney must review all ⚠️ (flagged) and ❌ (removal recommended) entries before any action.